**`supplier-bid.md`**

`supplier-bid.md` (2026-10-13, supplier RFP loop) was the eighth handoff contract in the Claude for Manufacturing plugin. The `supplier-quote-request` skill emits each bid at ingest and emits the selection record when the buyer decides. That same skill consumes the contract for comparison, and `quote-build` consumes the awarded bid as an outside-processing line. The contract is the shape that the mandated response format in `skills/supplier-quote-request/reference/bid-comparability.md` asks for, so an off-format bid shows exactly which fields it did not supply.